Dana administers a third-party (3P) deployment of Claude Desktop for a logistics company with staging and production environments. A script on each device supplies the inference credential, and she had been shipping two nearly identical copies of it, each with its environment name hard-coded.

Claude Desktop v2.110.0 (2026-09-15) added `inferenceCredentialHelperArgs` for 3P deployments. It is a list of arguments passed, in order, to the script named by `inferenceCredentialHelper`, so that one installed script can serve several environments. Dana can rewrite her script to read the environment name from its first argument, install that single copy everywhere, and put a different value in `inferenceCredentialHelperArgs` for each environment's configuration. When the key is unset, the script runs with no arguments, as it did before this release, so existing configurations were unaffected.